**Adding keyboard input to a desktop driver changes what its constructor needs**

A driver with only screenshot and click methods constructs without an approval callback, and those tools are enabled by default. Add a method for `type`, `key`, or `hold_key`, or override `execute` (which counts as all three), and `BetaAbstractComputerToolset20260801` raises a configuration error at construction. This rule belongs to the beta computer toolset in the Claude Python and TypeScript SDKs. You can switch the keyboard tools off in `configs`, or keep them and pass `confirm`:

```python
# MyDesktop, display and ask_user are your own code
desktop = MyDesktop(
    display,
    confirm=lambda context: ask_user(f'Allow the "{context.member}" tool?'),
)
```